A developer building trial-eligibility screening finds that a keyword search flags a patient for chest pain when the note says the patient denied it. She needs test text containing such traps.

The made-up consult note bundled with the clinical-note-extract skill, in Anthropic's anthropics/healthcare repository, has several. The skill labels findings on three independent axes: `presence` (present/absent/possible), `temporality` (current/historical/hypothetical) and `experiencer` (patient/family_member/other). The note includes:

- Denied symptoms: "Denies chest pain. Denies hemoptysis."
- A past condition: "Prior DVT (2015, completed anticoagulation)."
- A relative's condition: "Mother with emphysema."
- A diagnosis still in question: "Rule out alpha-1 antitrypsin deficiency — send level."
- A conditional warning: "Monitor for pneumonia given ICS start; return if fever or purulent sputum."
- A missing test: "DLCO not performed — patient unable to tolerate."

The last line concerns another rule of the skill: absent values are returned as explicit nulls with a reason, never as guesses.